**Q: For Claude for Outlook, I believe I need our Global Admin to approve something before the manifest gets generated. Do I have the order right?**

You do. Deploying Claude for Outlook through the `claude-for-msft-365-install` setup requires Microsoft Graph admin consent: a Global Admin opens one URL and clicks Accept. The setup wizard handles this before generating the manifest so that Claude can ask which app registration your organization uses. If it uses Anthropic's app, no `graph_client_id` is needed. If it uses its own Entra app, Claude captures that app's `graph_client_id` for the manifest.